Screenwriters using a script-feedback app upload anything from a half-page scene to a season of drafts. The developer has one tool that reads a whole file and another that returns a summary, and he wants the right one picked without a model round trip in between.

Conditional tool selection, a pattern of programmatic tool calling, does this. Claude's Python code runs in a code execution container (`code_execution_20260120` or later), inspects metadata first and then branches:

```python
path = "/tmp/example.txt"
file_info = json.loads(await get_file_info({"path": path}))
if file_info["size"] < 10000:
    content = await read_full_file({"path": path})
else:
    content = await read_file_summary({"path": path})
print(content)
```

The metadata arrives as a string, so `json.loads` parses it. A `size` below 10000 leads to `read_full_file`, and anything else leads to `read_file_summary`. All three tools need the code execution version in `allowed_callers`.